`memory_sync_deletions` (TypeScript: `memorySyncDeletions`; Go: `MemorySyncDeletions`) decides whether files that the agent deletes locally are deleted from the memory store too. It is one of two memory sync options on `EnvironmentWorker`, the SDK worker for self-hosted Claude Managed Agents (beta). The other, `memory_sync_interval` (TypeScript: `memorySyncIntervalMs`; Go: `MemorySyncInterval`), sets the shortest time between two syncs during a running session and defaults to 15 seconds. No timer drives it: the worker checks the interval after every call to a tool that runs in your sandbox.